A gift-guide site for gadget shoppers wants its assistant to be dependable about products from late summer 2026. The developer has shortlisted Claude Haiku 5.5 and Claude Fable 5.2 and hasn't yet checked how far forward each model's knowledge runs.

The figure to compare is the reliable knowledge cutoff: the date through which a model's knowledge is most extensive and reliable. In the current lineup it splits two and two.

| Reliable knowledge cutoff | Models |
| :-- | :-- |
| October 2026 | Claude Sonnet 5.6, Claude Opus 5.6 |
| June 2026 | Claude Fable 5.2, Claude Haiku 5.5 |

August and September 2026 fall after the cutoff of both shortlisted models and before the cutoff of the other two. He moves Claude Sonnet 5.6 (`claude-sonnet-5-6` on the Claude API) onto the shortlist. Its training data cutoff is October 2026 as well, the same month as its reliable knowledge cutoff.